Whose identity does Claude use when a Claude Tag Bundle supplies a Google service account key? Unless told otherwise, it is the service account's own. An organization that wants Claude to act as a particular Google Workspace user first needs a Google Workspace administrator to grant the service account domain-wide delegation. It then puts that user's email address in the optional `subject` field, inside the `auth` object of the `gcp_service_account_key` credential. This applies to the beta Claude Tag API, which is offered only to Claude Enterprise organizations.